A developer building a tutoring bot for number-theory students pasted entire files into every prompt, just in case Claude needed them. Prompts grew long, and much of the pasted code had nothing to do with the student's question.

Claude's text editor tool removes the guesswork, because its flow starts with looking. Send `claude-opus-5-6` the tool (type `text_editor_20250728`) and a prompt such as "There's a syntax error in my primes.py file. Can you help me fix it?" Claude assesses what it needs to inspect, and the Messages API response contains a `tool_use` content block, Claude's request to run a command, with `view`:

```json
{
  "type": "tool_use",
  "id": "toolu_01A09q90qw90lq917835lq9",
  "name": "str_replace_based_edit_tool",
  "input": {
    "command": "view",
    "path": "primes.py"
  }
}
```

The `path` can also be a directory, such as `src/`, when Claude wants a listing. The bot supplies what was asked for, and edits come after that examination.